General counsel at a museum has a finished draft contesting the removal of an exhibition video and wants a last check before it goes to the platform. The takedown skill in Anthropic's claude-for-legal ip-legal plugin builds that check into `--counter` mode as a gate, a warning box with four confirmations required before a DMCA counter-notice leaves.

The user confirms that the material was removed in response to a §512 notice rather than a TOS (terms-of-service) action. The user confirms a good-faith belief that the removal was a mistake or misidentification. The third item is readiness to be sued in federal court in the claimant's district, with budget, counsel and risk tolerance all set. The fourth is that an attorney has reviewed the counter-notice before it is sent. The gate runs every time in this mode.